**An edit that won't save, and replies at standard speed**

A drive-through ordering assistant was configured for the quickest possible replies and reaches its model through Microsoft Foundry. After an upgrade from 0.16.0, answers arrive more slowly, nothing reports an error, and the developer can't save the agent.

The quick-reply option is fast mode. When self-hosted Claude Managed Agents is upgraded to 0.20.0 from 0.16.0 or earlier, agents must be updated to meet the requirements for fast mode if they use it in either of these ways:

- with Claude Opus 4.8
- with any model on Amazon Bedrock, Microsoft Foundry, or a `bedrock-invoke` model gateway

Without the update, existing agents run at standard speed with no error. Such an agent also can't be saved, and a session's model can't be overridden with fast mode.